Lucía manages developer laptops at a software agency on Claude Enterprise. She configured Claude Code through its managed settings weeks ago, yet the page that compares her organization's setup with Anthropic's recommendations says "Check manually" beside a related control. She wonders whether her configuration broke.

The label is about what the page can see. That page is the security center ("Security posture" in Organization settings), and it shows "Check manually" when a setting is managed outside Claude's admin settings, where the security center can't read it. A device management tool and Claude Code managed settings are two such places.

The way forward is attestation, in which a person records the control's current state in the security center. Lucía looks up the value where it is actually managed, and the control can then be attested to in place of an automatic check.